**Finance wants our Claude API agent's token use down. Someone suggested lowering "effort." Does that only shorten the final answer?**

It reaches further than the final answer. Effort sets the tradeoff between thoroughness and token efficiency, and on models that support the parameter, a lower value changes how the agent works along the way. Expect fewer tool calls, with work consolidated into the calls that remain. Expect less preamble and terser confirmations as well.

`medium` is often a favorable balance, so try it first. The request fragment looks like this:

```json
{
  "output_config": {"effort": "medium"}
}
```

You are trading away some thoroughness, so keep `max` for any agent where correctness matters more than cost.